**Q: I'm new to building with Claude, and my app does lots of different things. Which kinds of tasks get better when Claude reasons before answering?**

Look for the hard problems in your app. Extended thinking, the feature that lets Claude reason step by step before its final response, helps with math and multi-step logic, code debugging, regulatory analysis, and anything that involves trade-offs or comparing options. Planning a road trip with two stops while weighing weather against drive time is a good example of the last category, because it is a real trade-off. Simple classification, extraction and boilerplate fall outside this list, and there thinking only costs latency and tokens.